Two online furniture stores add Claude-based helpers. The first answers a request for a compact sofa with listings from its catalog. The second shows the same kind of listings and also displays Claude's unrestricted reply next to them. Claude Platform, which classifies offerings as promptable or non-promptable by what end customers can do, treats these products differently. The first store runs a non-promptable shopping assistant, and the second store's unrestricted replies make its shopping assistant promptable.